A supplier phones an accounts payable specialist at a catering company and reads out a confirmation, asking which payment it belongs to. The specialist also wants to check the bill behind it and see which charges repeat. The company uses BILL, connected to Claude.

The BILL integration for Claude has six payables tools, meaning operations on what a company owes and pays:

- `payables_find_payment_by_confirmation`
- `payables_get_bill`
- `payables_get_payment`
- `payables_list_bills`
- `payables_list_payments`
- `payables_list_recurring_bill_templates`

Going by the names, `payables_find_payment_by_confirmation` fits the supplier's question. The two `get` tools concern a single bill or payment, and the three `list` tools cover bills, payments and recurring bill templates. The integration is read-only and runs with the specialist's own BILL permissions, so these tools look records up and do not pay or edit anything.